`--timeout=90s` sets how long `kubectl wait` watches for server pods to be deleted before a database swap of self-hosted Claude Managed Agents on Kubernetes. It belongs to the second of two commands, which you run after the dispatcher and sandbox pods have been stopped:

```bash
kubectl -n cma-server scale deployment/$server --replicas=0
kubectl -n cma-server wait --for=delete pod -l anthropic.com/role=server --timeout=90s
```

The `$server` variable holds the server Deployment's name, and the first command scales that Deployment to zero replicas.